**`autoModeEnabled` in Code sessions**

`autoModeEnabled` is the Claude Desktop on 3P (third-party) configuration key that controls **Auto mode** in Code sessions, which run the embedded Claude Code engine. It belongs to the always-applied keys, which the app passes directly to the Claude Code process. It is not the only switch for the mode, however: a Claude Code managed-settings file deployed separately from the app can also turn Auto mode off.